**Our customer wants to bring their own bucket and their own key. Which Enterprise Frontier Safeguards features should I check on their profile?**

Look at `storage` and `cmek` in `programs.efs.features`, which you get by retrieving the user profile with `GET /v1/user_profiles/{id}`. Enterprise Frontier Safeguards (EFS) has four features, and each lets the customer's traffic use something specific:

* `storage`: a bucket that you, the platform, or the customer holds.
* `cmek`: an encryption key that you or the customer holds.
* `data_retention_exemption`: models that normally require data retention.
* `human_review_exemption`: a workspace with Anthropic Human Review turned off.

Each feature reports its own `status` of `active` or `inactive`, so check the two you need individually.